A viewer that jumps to the evidence for one of Claude's statements needs a page to open. For a file supplied in PDF format with citations enabled, the Claude API reports the location as a range of page numbers, with counting that begins at 1 rather than 0. The underlying units are sentences, produced after the API pulls the text out of the file. Images within the file cannot serve as cited evidence. This page number range is the location format that the citations feature uses for PDF documents.